**Questions and answers: approving a billing connection in Claude Platform OAuth (beta)**

**What does the app send to request a billing connection?**
It posts a pushed authorization request (PAR) to `https://auth.claude.com/v1/oauth/par`. Besides client authentication, the body has `response_type` set to `code`, `client_id`, `redirect_uri`, `scope`, `state`, `code_challenge`, `code_challenge_method`, `connection_type`, `connection_auth_target` and `user_profile_id`.

**Which scope values are valid there?**
Two: `billing:attribution`, or `billing:attribution offline_access`. The second form also gives the app a refresh token.

**Who approves the connection?**
An administrator does, for a whole organization. That is the meaning of `connection_type=organization_shared`.

**Where do the connection's requests route?**
To the owner of the OAuth app, as expressed by `connection_auth_target=platform`.

**How does the request identify the customer?**
Through `user_profile_id`. The profile belongs to the developer's organization, represents the customer, and must not be archived.

**Should all of those parameters be repeated in the browser URL?**
No. The PAR endpoint responds with status 201, a `request_uri` and an `expires_in`. The link to the approval page at `https://auth.claude.com/oauth/authorize` carries just `client_id` and that `request_uri`.

**What comes back after approval?**
`auth.claude.com` redirects the browser to the app's `redirect_uri` with three query parameters. `code` is the authorization code for the token endpoint. `state` has to equal the value that the app sent. `iss` has to be present.

**Why doesn't `iss` say `auth.claude.com`?**
The expected value is `https://identity.anthropic.com/users`, which is a different host from the OAuth endpoints. Compare against that exact string, and treat an absent `iss` as a failed check.